A sales-enablement app emails an account manager every time a webhook arrives about a client's safeguards approval. One approval produced three emails, and another email arrived when nothing appeared different. Deduplicating by event ID didn't help.

Claude Platform's `user_profile.program_status_updated` event can behave this way for platforms offering Enterprise Frontier Safeguards (EFS). One change might produce several events, each with a different top-level `id`, which is why ID-based deduplication missed them. An event can also arrive with no visible change in the user profile's `programs.efs` field (`Programs.Efs` in C# and Go). The event means only that the status might have changed.

A better handler compares state. It retrieves the profile named in `data.user_profile_id` with `GET /v1/user_profiles/{id}`, compares `programs.efs` with the copy it saved last, and sends the email only when the status or a feature differs.